Starting a message batch, looking one up by its ID, and listing existing batches are three calls in the Anthropic Python SDK. Starting one is a POST to `/v1/messages/batches` that yields a `MessageBatch`. A lookup is a GET to `/v1/messages/batches/{message_batch_id}`, which also yields a `MessageBatch`. Listing is a GET to `/v1/messages/batches` and yields `SyncPage[MessageBatch]`. These are `create`, `retrieve` and `list`, all found on `client.messages.batches`.

```python
batches = client.messages.batches
new_batch = batches.create(**params)
one_batch = batches.retrieve(message_batch_id)
batch_page = batches.list(**params)
```